A type checker such as `pyright` or `mypy` is an effective detector of unmigrated code after the `anthropic` Python SDK moves from 0.x to 1.x. With 1.x installed, nearly every call site that was missed appears as a type error. A project that has a checker configured should run it as part of verifying the upgrade. Coverage is close to complete rather than total, so repeated code searches still belong alongside it.